**Q: Which endpoint does the Zoom plugin's weekly report example hit?**

It calls GET `https://api.zoom.us/v2/report/users`. The example is the function `generateWeeklyReport()` in the Zoom plugin's guide "Backend Automation with Server-to-Server OAuth" (repository anthropics/knowledge-work-plugins). The date range goes in the `from` and `to` parameters, set to the start and end of the week. The request carries a Bearer token obtained from `getZoomToken()`, the guide's token helper.

```javascript
const response = await axios.get(
  'https://api.zoom.us/v2/report/users',
  {
    params: {
      from: startOfWeek(),
      to: endOfWeek()
    },
    headers: { Authorization: `Bearer ${token}` }
  }
);

return response.data.users;
```

The function returns the `users` field of the response. For other reporting endpoints, the guide sends readers to the plugin's zoom-rest-api skill.